The contractor agreement or statement of work (SOW) for a new engagement has to be written somewhere else, because the skill that analyzes how to classify the worker does not draft either document. That skill is `worker-classification`, which tests a proposed arrangement as employee, independent contractor, temp or vendor and ships in the employment-legal plugin of Anthropic's claude-for-legal GitHub repository.